**Q: Our platform team trims storage costs by adding delete lifecycle rules and disabling versioning on every bucket. Any reason to skip the one Anthropic's Terraform file made?**

Yes, skip it. For customer-owned storage on Google Cloud in Enterprise Frontier Safeguards (beta), changing what `customer-bucket-setup-gcs.tf` created can lose data or end Anthropic's access to the bucket. Both of your team's edits are on the list of changes to avoid:

- adding a lifecycle rule that deletes objects
- turning off versioning
- changing or removing the file's rules, roles, grants or labels
- turning on soft delete, a retention policy, object retention, a default hold or Requester Pays

The bucket already has lifecycle rules of its own. They delete each object of Sealed Safety Data after it's 28 days old and permanently remove it at least a day later.